All the volunteer coordinator wanted was for Claude to look up shift times, yet the sign-in screen for her rostering app asks for rights to messages and member records too. She wonders whether she clicked something wrong.

She did not. When someone authenticates a custom connector, which links Claude to a remote MCP (Model Context Protocol) server, Claude requests the permissions that the server advertises. That list can be broader than the tools the person plans to use. The server can narrow it.

During authentication she should read what the MCP server is requesting from the application and limit those scopes (the individual permissions) when possible. If the requested permissions seem unnecessary and she cannot trim them, she should deny access.